**Q: I'm pretty new to Claude Code, and an error just called one of my plugin marketplaces "seed-managed." I never turned on anything with that name. What does it mean, and how did it get that way?**

The term describes how the marketplace was put in place. A marketplace, the catalog that Claude Code installs plugins from, counts as seed-managed when an operator filled it in ahead of time through `CLAUDE_CODE_PLUGIN_SEED_DIR`. So the label points to setup work done by an operator, which explains why you don't remember enabling it.

The status has a practical consequence: Claude Code handles a seed-managed marketplace as read-only. If you run `claude plugin marketplace update <name>` against it, you get `Marketplace '<name>' is seed-managed (<dir>)` and a hint to ask your admin.